A missing or wrong `iss` on the callback from your sign-in request to `auth.claude.com` rules out any redirect to Claude's `redirect_uri`. In sign-up from a connector with Claude, which is in beta, your authorization server sends the browser to an error page on your own site instead. Treat an unrecognized `state` the same way: one that matches neither an authorization request that you saved from Claude nor a flow that your product started.